**Do I need to react when an idle event names my running tool?**

No. If the client began the call when its event arrived, an idle event pointing to the same call requires nothing new, and starting the tool again would run it twice. The session simply has nothing else running while the tool works. In Claude Managed Agents (beta) with async tools, the mode that lets the agent work around open calls, that state is reported as `session.status_idle` with `requires_action`. Its `event_ids` list holds the call event's ID, possibly on more than one occasion.